Preserved thinking is limited to select Claude models, and the selection changes from one platform to another. The feature decides whether Claude can use a thinking block, its reasoning from an earlier turn, when your code sends that block back. Claude Sonnet 5.6 shows the variation: it has preserved thinking on the Claude API and on Microsoft Foundry (hosted on Azure), but it is missing from the list for Amazon Bedrock, although Amazon Bedrock (bedrock-runtime) includes it.